A chief privacy officer has signed off on a year of feature reviews and vendor contracts, while the public statement of how the company uses data has gone untouched. He wants to find out whether day-to-day decisions have outrun the written text.

The `/policy-monitor` skill in the privacy-legal plugin, from Anthropic's claude-for-legal repository, is built for this. It crawls the folder or shared drive where completed privacy impact assessments (PIAs), data processing agreement (DPA) reviews and triage results are saved, and detects when the team's practice has drifted ahead of its written policy.

Two locations make it work, and Part 5 of the plugin's cold-start interview asks for both. The first is the output folder path, without which the drift sweep runs only in direct-query mode. The second is the actual privacy policy document, which Claude needs to read in order to suggest edits when drift is found.